A CRUD app (one built around create, read, update and delete operations) was the alternative that Datadog's VP of engineering, Sesh Nalla, addressed when explaining why Datadog built Temper, its kernel for agent-written specifications. He said Claude Code can build a CRUD app in TypeScript or Python very well. His objection was that normal CRUD apps spread control logic across routes, database constraints, service code, background jobs and documentation. Such an app may have good tests and coverage, he said, but its operational mode, generally a state machine, stays implicit in the codebase.